Habit led a developer at a coffee-subscription company to write the new handler like all the others: decode the JSON into a struct first, then do something with it. This route receives notifications from Claude Managed Agents, and the plan was to turn the struct back into text for the authenticity check.

That order is backwards for Managed Agents webhooks in the Rust SDK. The beta verification method takes the raw request body as input, and the parsed event is its output:

```rust
// body: the raw request body; headers: the delivery's headers
let event = client.beta().webhooks().verify(&body, &headers)?;
```

The handler should therefore hold on to the body as received, pass it in with the headers, and work from `event` afterwards. The call checks the delivery's signature and timestamp before it hands the event back.